**Prefix check results, block by block**

The prefix check marks each returned thinking block valid or invalid on Claude models with preserved thinking, such as Claude Sonnet 5.6. The table covers a conversation where thinking 1 to 3 already exist and Claude then produces thinking 4.

| Action | Thinking 1 | Thinking 2 | Thinking 3 | Thinking 4 |
| --- | --- | --- | --- | --- |
| Append message 4 | valid | valid | valid | valid |
| Change turn 2's message | valid | invalid | invalid | valid |
| Change `system` or `tools` | invalid | invalid | invalid | valid |